**An old block in the repository hides tools**

Months ago, someone on Hana's mobile team blocked Claude from touching their issue tracker integration and committed that setting. Now Hana wants Claude to update tickets from a Claude Code cloud session, but the tracker's MCP (Model Context Protocol) server shows only part of its tool set, with a count in the style of `3 of 13 tools available`.

One cause to check is a deny rule in the repository's `.claude/settings.json`. Such a rule can name a single MCP tool or the whole server, and either form can leave Claude unable to use tools in the cloud session. The fix is to remove that rule, provided the session reads that file. If the file holds no matching rule, Hana should consider other causes, such as a full tool name over 128 characters.